**Q: Do permissions on custom tool calls concern me if the worker is my own code? I thought that was handled entirely elsewhere.**

They do concern you. In a Claude Managed Agents self-hosted sandbox (beta), each custom tool call has a permission outcome, and a worker you write yourself should act on it. That mirrors the prebuilt SDK worker, `EnvironmentWorker`, which acts on the outcome of every custom tool call in certain SDK versions. Because the behavior depends on the version, don't assume that any given release has it.

This matters on Claude Models on Google Cloud (Anthropic managed) in particular, since there you write your own worker. Make the permission outcome part of how it handles each `agent.custom_tool_use` event.